**The eval behind the latency cookbook**

The latency cookbook in Anthropic's Claude Cookbooks is evaluated on a simulated auto-claims job. One adjuster request covers one claim: the assistant works from a lengthy policy manual placed in its system prompt, retrieves information through tools, and ends the task with a call to that task's recorder tool. The insurer, Acme Insurance, does not exist, and the people, shops, claims and policies are all fictional, so any likeness to a real one is a coincidence. This eval is the `desk_agent` package, found under `latency_optimization/desk_agent` in anthropics/claude-cookbooks.